Passing a check against Anthropic's recommended configuration shows that a Claude Enterprise setting matches the recommendation; it doesn't certify the organization's security. Readers can tell manually confirmed controls apart from results Claude checked automatically because the two are labeled separately. This limit, guidance without a guarantee or certification, holds for both the security center page and its PDF report.